Four files under `/tmp/tear-sheet/` hold the research behind a sales briefing made with the S&P Global plugin:

- `company-profile.txt`: company profile, from Query 1
- `financials.csv`: raw financials, also from Query 1
- `earnings.txt`: strategy and earnings results, from Query 2
- `relationships.txt`: relationships and news results, from Query 3

Saving is not deferred to the end of the research; Claude is instructed to write each file immediately after the matching query returns. The rule comes from `sales-bd.md`, the reference for the plugin's Sales / Business Development tear sheet.